The Helm instructions for upgrading a Claude Enterprise MCP tunnel also act as the fallback for Argo CD and for `kubectl apply`, Kustomize included, wherever those tools have no instructions of their own. By default, Helm commands use `values.yaml` and the name `mcp-tunnel`, and an install named differently puts its own name in every step and command. Docker Compose commands are run in the install's deployment directory. A step that states something else overrides these defaults.